**We have a solid ops team and spare servers. Wouldn't self-hosting the sandbox for Claude Managed Agents automatically be the more secure pick?**

Spare capacity isn't the deciding test. For Claude Managed Agents (beta), the recommended choice is a cloud sandbox, and a self-hosted sandbox is for the case where the agent's tools must run on infrastructure you control.

What the choice decides is who secures the sandbox. With a cloud environment, Anthropic does. With a self-hosted one, isolation and hardening become your responsibility, you set network limits in your own firewall, and environment variable credentials are not available. The web tools still run on Anthropic's servers, beyond your firewall's reach. Neither option changes how long session history is kept. Unless a tool has to run on your machines, go with cloud.